Kofi, the lone operations engineer at a small startup, has wired up enough integrations to expect a chore. When the team asks for GitHub activity to reach Claude, he starts sketching a small server with a public URL to catch the notifications, plus a firewall opening for it.

He can drop that plan. With Claude Tag, events from connected services, like GitHub activity, are delivered directly to Anthropic. There is no inbound listener to configure on the startup's side, so Kofi has no event receiver to build or host.

Requests that Claude makes to the startup's services are a separate matter. If sessions run in an Anthropic-hosted environment and the GitHub organization has an IP allow list, Kofi still adds Anthropic's outbound IP addresses to it.